**Why does a simple lookup open so many documents?**

*Our internal wiki bot has search and document tools. On Claude Opus 5.6 it seems to read half the wiki for a one-line answer, and the bill shows it. Did I misconfigure something?*

Probably not. Given search or document tools, Claude Opus 5.6 might read more than Claude Opus 5.5, and sometimes more than the task needs. It's a difference in working style, and a prompt can adjust it.

If the extra reading raises your costs, prompt the model to keep its research focused. Apply that prompt in new conversations: changing the system prompt ahead of thinking blocks you send back counts as editing earlier turns, which returns a 400 error by default on Claude Opus 5.6.